In a museum's chat guide, a visitor's question is occasionally declined by a safety classifier, which the Claude API reports as `stop_reason: "refusal"`. The developer then inserts a homemade line telling Claude Opus 5.6 that the last question was blocked and lets the chat carry on. Transcripts show the guide sometimes telling visitors that the block looks like a mistake, which reads as the museum arguing with itself.

This is a known behavior of Claude Opus 5.6. When an application informs the model of a refusal and continues the conversation, the model might say that the refusal looks mistaken. How the refusal is described makes a difference. Anthropic suggests specific wording for telling the model about a refusal, and using it in place of the homemade line reduces these remarks, though some may still appear.